**Q: I'm new to this. Someone mentioned Cox Communications has a marketing agent called CAMI. What is it, and what does it do?**

CAMI stands for Content and Audience Mapping Intelligent assistant. It is the marketing member of Cox's family of marketing and sales agents, which the team named "ami," the French word for friend. A Claude case study dated June 29, 2026 explains that CAMI works from a shared knowledge base to generate the campaign brief, plan the work and produce content. That content is tailored to each of the 120 micro-industries and eight customer segments that Cox's B2B unit markets across. CAMI takes into account how many products a customer already has, how the customer uses them, and what competitive intelligence suggests about the customer's area.